The fakechat server, part of the Claude Code plugin for testing the channel contract in a browser, prints its URL to stderr when it starts:

```
fakechat: http://localhost:8787
```

Opening that address in a browser brings up the page where the user types messages to the Claude Code session. A different port can be chosen by setting `FAKECHAT_PORT`.